**Q: Nervous first-timer here. If I hook an app up to Claude with a custom connector, am I handing Claude my password?**

With OAuth sign-in, no. Adding a custom connector, which links Claude to an application through a remote MCP server, typically takes you through an OAuth authentication process. You sign in to the application securely and grant specific permissions. Claude can then interact with the application on your behalf without ever seeing your actual password. OAuth is the usual route but not the only one: some connectors use an API key or another fixed credential instead of, or in addition to, OAuth. You can revoke permissions at any time by disconnecting the connector in Claude's settings or in the third-party service's security settings.